Check the spelling before you save a new name for a live Linked billing app in the Claude Platform OAuth beta, because there's no waiting period in which the old name stays visible. A change is in effect as soon as it's saved in the Claude Console, and customers encounter it ahead of Anthropic's decision. Whoever saved the change is usually emailed that decision. Until the review ends, the status displayed for the app is **In review**.